For the current results of an organization's security controls in Anthropic's Compliance API, use the Security posture results endpoint, keeping in mind that a control named in an activity may be left out of it. Silence in the Activity Feed is no proof that attestations stayed the same. Changes made while the Compliance API was off, or before the feed started recording these activities for the organization, are never backfilled, and in rare cases a change of any kind goes unrecorded.